The memory tool comparison in the Claude Cookbook context engineering tutorial (March 20, 2026) ran one follow-up research task twice with the Claude API's `memory_20250818` tool. With the previous session's notes in `/memories`, the agent made 4 file reads and 3 memory operations, and its context peaked at 172,623 tokens. With `/memories` empty, it made 8 file reads and 2 memory operations, and its context peaked at 333,977 tokens. The figures come from that run, where the earlier notes were comprehensive.